**How to Follow an Embedded Zoom Meeting Through Its Lifecycle in React Native**

The `zoom-meeting-sdk-react-native` skill, part of the partner-built Zoom plugin in anthropics/knowledge-work-plugins, orders the life of a meeting embedded in a React Native app as five stages:

```
init -> auth -> join/start -> in-meeting -> cleanup
```

The package `@zoom/meetingsdk-react-native` is a JS wrapper over Zoom's native Meeting SDK, and the skill lists six core APIs on it:

```
initSDK(config)
isInitialized()
updateMeetingSetting(config)
joinMeeting(config)
startMeeting(config)
cleanup()
```

1. **Init.** Initialization comes first. The wrapper calls named for it are `initSDK(config)` and `isInitialized()`.
2. **Auth.** Authentication is the second stage, placed before any meeting is entered.
3. **Join or start.** The path forks here. The join pattern uses a JWT, a `meetingNumber` and a password, and the wrapper call is `joinMeeting(config)`. The host start flow is ZAK-based: pass the ZAK token as `zoomAccessToken`, with `startMeeting(config)` as the matching call. Both calls return numeric status/error codes from the native layer, so expect a number.
4. **In-meeting.** This stage covers the time between entering the meeting and cleaning up.
5. **Cleanup.** The lifecycle closes with this stage, for which the wrapper offers `cleanup()`.

The skill expands on the stages in `concepts/lifecycle-workflow.md` and on the calls, including `updateMeetingSetting(config)`, in `references/wrapper-api.md`.